The release checklist for a veterinary clinic's intake assistant has one test for the move from Claude Opus 4.6 to Claude Opus 5.6: replay 500 saved Messages API requests and count the 400 errors. A count of zero shows only that the requests are accepted, because several changes return no error.

Coming from Claude Opus 4.6, check these on Claude Opus 5.6:

* A request that omits effort runs at `medium` instead of `high`.
* Thinking summaries arrive only after the reasoning ends.
* Compaction (beta) summaries are long, and a low `max_tokens` can cut one off.
* Context editing (beta) clears tool results without warning the model first.
* A response to a tool result might have no `text` block.
* The same text can take up to about 35 percent more tokens.
* Image limits rise to 2,576 pixels on the long edge and 4,784 visual tokens.